**We're moving a Claude Opus 4.6 workload from the Claude API to Amazon Bedrock. I assumed `claude-opus-4-6` works everywhere, so I can keep the model name as is, right?**

No, Amazon Bedrock has its own identifier for this model. Claude Opus 4.6 is served there on the `bedrock-runtime` endpoint, meaning the InvokeModel and Converse APIs, and that endpoint uses Bedrock-style model IDs. The value you need is:

```
global.anthropic.claude-opus-4-6-v1
```

The shorter `claude-opus-4-6` belongs to the other platforms: the Claude API, Microsoft Foundry, Claude Platform on AWS, and both the Google managed and Anthropic managed versions of Claude Models on Google Cloud. As part of your move, replace the model name in your InvokeModel or Converse calls with the Bedrock-style ID.